An integrator reviewing Anthropic's Claude for Manufacturing plugin for a machining client wants to know whether the model types the one-day summary itself each morning or whether code builds it.

Code builds it. In the plugin's morning-plant-pulse skill, the one-day summary is the short Operations page. Its reference file, `reference/short-page.md`, is loaded at step 3.4. The page is rendered by the script `scripts/render_short.py`, which takes the compute engine's output from the same run.

The skill's instruction to Claude is direct: "you run it and report it, you do not write it." Claude's part is therefore to run the script and report the result. An integrator who wants to see how the page is produced should read `render_short.py` and the engine output that feeds it, because Claude does not compose the page.